Pasting an upload's identifier into the prompt sentence was the first attempt by the developer of an astronomy club's newsletter tool. The C# code had sent an observing guide PDF to Claude and now needed to attach it to a question properly.

A file uploaded through the Claude Files API enters a message as its own content block. The block is a `DocumentBlockParam`, its `Source` is a `FileDocumentSource`, and the `FileID` property holds the upload's `ID`. With `meta` as the `FileMetadata` returned by `client.Files.Upload`:

```csharp
new UserMessageParam
{
    Content = new List<ContentBlockParam>
    {
        new DocumentBlockParam { Source = new FileDocumentSource { FileID = meta.ID } },
        new TextBlockParam { Text = "Summarize this document." },
    },
}
```

The document comes first in the list, and the `TextBlockParam` with the prompt follows. This works without a beta header on Anthropic C# SDK 12.41.0 or later. The message fails if the file has expired.